`generate-account-plan` is a command in the Common Room plugin, a partner-built plugin kept in Anthropic's anthropics/knowledge-work-plugins repository on GitHub. It generates a comprehensive strategic account plan for one company, and its argument is a company name or domain. The command file, `partner-built/common-room/commands/generate-account-plan.md`, opens this way:

```
---
description: Generate a comprehensive strategic account plan
argument-hint: <company name or domain>
---

Generate a comprehensive account plan for "$ARGUMENTS".
```

The plugin connects Claude to Common Room's MCP server.